Each Claude Code subagent, an isolated Claude instance with its own context window, starts fresh: it carries neither the history of the conversation nor any invoked skills. Several subagents can run in parallel, and their permissions can differ. Anthropic's example is a research subagent that might have read-only access while an implementation subagent gets full editing capabilities.